**A teammate says the Sentry connector for Claude can only read error data. Is he right?**

He is mistaken, going by the connector's Claude marketplace listing. Reading is part of it: the connector can access Sentry Issue and Error details and query for project information. The listing also says it can create projects, which is a change rather than a read. Beyond that, it can trigger a Seer Issue Fix run to generate root cause analysis, and it can retrieve solutions. So the described abilities span looking things up, creating a project, and starting an analysis run.